Programmatic Tool Calling (PTC) in the Claude API moves arithmetic and aggregation into Python code that runs in the code execution environment. In the Claude Cookbook expense example of November 24, 2025, `claude-sonnet-4-6` did not have to mentally track and sum dozens of expenses with complex metadata, because its code did the calculation. Three effects followed: less cognitive load on the model, precise calculations, and a context free of irrelevant metadata such as receipt URLs and merchant locations.